Five callbacks in the Zoom Video SDK for Windows answer incoming live stream operations, and every one starts with `bool bSuccess`. Four of them follow it with a stream key ID: `onBindIncomingLiveStreamResponse`, `onUnbindIncomingLiveStreamResponse`, `onStartIncomingLiveStreamResponse` and `onStopIncomingLiveStreamResponse`. The fifth, `onIncomingLiveStreamStatusResponse`, follows it with an `IVideoSDKVector<IncomingLiveStreamStatus>*`. A separate method, `onLiveStreamStatusChanged`, covers live stream status. The partner-built Zoom plugin in Anthropic's knowledge-work-plugins repository lists all six in the C++ callback interface `IZoomVideoSDKDelegate`.

```cpp
virtual void onStartIncomingLiveStreamResponse(bool bSuccess, const zchar_t* strStreamKeyID) = 0;
virtual void onIncomingLiveStreamStatusResponse(bool bSuccess,
                                                IVideoSDKVector<IncomingLiveStreamStatus>* list) = 0;
```